**If nothing throws an error, am I finished upgrading?**

*I switched our staging app from Claude Opus 5.5 to Claude Opus 5.6, and the error dashboard is empty. Ship it?*

Not yet. The two models differ in two ways, and your dashboard sees only one of them. Breaking changes, such as the data retention requirement or rejected schema keywords, mostly show up as API errors. Behavior differences can affect your application while every request succeeds.

Review these areas by hand: effort levels, the timing of thinking summaries, what happens to thinking blocks on model switches and across accounts, compaction (beta), context editing (beta), tool calls, and the model's working style in research, writing, and planning.